Someone who wants to add Claude Tag connectors (Claude's own credentials for tools) or bundles must hold either the Owner role or the Claude Tag Admin permission in their Claude organization. That person opens https://claude.ai/admin-settings/claude-tag, which is Organization settings > Claude Tag. If the place for managing connectors and bundles is missing there, the "Enable Claude Tag in Slack" switch has to be turned on first. The area that then shows up is named "Claude's access".